An engineer on a bike-rental fleet product is about to write a rollback routine. Registering a new rental shop with Anthropic stalled on a bad connection, and afterward two records existed for the same shop.

No rollback is needed. The records are user profiles, one of which is created for each end customer on the Claude API. The SDK can retry a request that times out, so a single create call can produce two of them. In Python:

```python
client = anthropic.Anthropic()

profile = client.user_profiles.create(
    external_user_details={"reference_id": "shop-4417", "country": "US"},
)

print(profile.id)
```

The `profile.id` in the response that came back is the only ID to store on the shop's customer record and send on its requests. The second user profile is harmless, and the engineer can delete it.